**A 400 error on a request with refusal fallbacks**

When the Claude API answers a refusal-fallback request with status 400, the beta string is worth inspecting. Only two dated `server-side-fallback-*` values are valid, and every other one returns a 400. The one that covers both shapes of the parameter, a model list such as `[{"model": "claude-opus-4-8"}]` and the scalar `"default"`, is `server-side-fallback-2026-07-01`. The earlier `server-side-fallback-2026-06-01` serves the list shape but not the scalar. In the Python SDK, the arguments to `client.beta.messages.create(...)` look like this:

```python
betas=["server-side-fallback-2026-07-01"],
fallbacks=[{"model": "claude-opus-4-8"}],
```